User activity for an organization comes from GET /v1/organizations/analytics/users as `SyncPageCursor[AnalyticsUserActivity]`. Analytics summaries come from GET /v1/organizations/analytics/summaries as `SyncPageCursor[AnalyticsSingleDayActivitySummary]`. Python code built on the Anthropic Python SDK requests either one with a `list(**params)` call under `client.organization.analytics`: on `users` for the activity records, and on `summaries` for the summaries.

```python
# client is the SDK client; params holds keyword parameters
analytics = client.organization.analytics
analytics.users.list(**params)      # AnalyticsUserActivity items
analytics.summaries.list(**params)  # AnalyticsSingleDayActivitySummary items
```